The token-checking library behind a violin-lesson scheduler asks for an expected issuer and an expected audience. Its developer typed in the host of the approval page and the site's own domain, and every Claude account login now fails.

Signing in with Claude, a Beta Service on Claude Platform, uses other values. In its ID token, `iss` (the issuer) is `https://identity.anthropic.com/users`, and `aud` (the audience) is the app's client ID. Those two belong in the library's settings.

Two more claims help here. `nonce` echoes the random `nonce` value that the app put in its authorization request. It is absent if the app sent none, and an app that sends one should check it. An ID token from a refresh has no `nonce`, so the check applies only at sign-in. `auth_time` gives the time the person last authenticated to Claude.